**Usage counts sent every few minutes by console-managed Claude Desktop on 3P**

Setting every connection-disabling key does not end the usage analytics counts that Claude Desktop on third-party (3P) can send to `api.anthropic.com`. On an app that gets its configuration from the Enterprise Admin Console, the counts go out at intervals of a few minutes while the app is being used. What determines whether they are sent is the organization's switch labeled **Report desktop usage to this organization**: the traffic occurs for as long as that switch is on.